"Confirm Cleanup + Upgrade Posture" is the fifth check in the Video SDK Windows runbook of the partner-built Zoom plugin (anthropics/knowledge-work-plugins). For cleanup, it says a Zoom Video SDK app on Windows should leave or end the session, release helper and client resources, and remove listeners so that a rejoin does not produce duplicate callbacks. For upgrades, it says to re-check SDK version compatibility before deployment updates.